Picking test configurations by instinct, the team behind a hotel guest-messaging bot stopped as soon as one cheaper Claude API setup passed its eval.

Ad hoc searches can skip cheap questions that a structured model × effort walk asks by rule. In the walk, a passing cell (a model tier at an effort level) becomes the incumbent, and the search steps down a tier into cells projected to cost less. Replays of two measured migrations found a missed probe in each. On the ordinary-workload eval, the real program never tried the next tier below its winner. On the frontier-hard eval, it never ran the mid tier's low-effort cell, although that cell was projected cheaper than the ones it did run.

The messaging team should list unprobed cells projected under the incumbent's cost, step down a tier, and keep going until no such cell remains.